While tidying an events board through Claude, a museum educator asks for several old posts to be deleted, then realizes one held next week's schedule. He also plans to clear out some comments and drop a former collaborator, and now wonders what can be undone.

In the Padlet connector for Claude, deleting a post or a section is a soft-delete, meaning the item remains recoverable. A dedicated restore tool brings it back, so the schedule can be recovered.

A small number of operations are irreversible: deleting comments, automations, or custom fields, and removing collaborators, invitations, or approved domains. The connector annotates these as destructive so that the assistant confirms with the user before proceeding. Both of his remaining tasks are in that group, so the assistant checks with him first.